The TTL walk simulation for Claude prompt caching sorts logged request timestamps and counts a hit whenever the gap to the previous request is <= the cache TTL (time to live). It is meant to be run once for each TTL that the platform offers. The difference between the results for the durations is the ceiling of the longer-TTL lever, that is, the most that moving to a longer cache lifetime could gain on the application's real traffic.